Priya signed up for a paid Claude plan with her work email, then changed jobs. The old mailbox is gone, she can't log in to Claude, and the charges keep appearing on her card. The usual refund request starts from inside the account, so she needs a different route.

She should contact the Claude Support team from another email address, such as her personal one, and cc the email address tied to the account she can't access. She then writes back to cancel the paid plan and request a refund, so the team can assist. This path covers anyone unable to log in to the Claude account associated with a payment; losing the sign-up email is one common example.